Viewing a saved memory, editing it, deleting it and disconnecting Claude are all actions open to a person who uses the Configure Memory plugin from the Claude marketplace. The viewing, editing and deleting cover anything in the person's Configure profile, their memory shared across AI assistants. The place to do all four is configure.dev.